**I heard that with RocketReach in Claude I can just describe who I sell to in normal language and get leads back, without setting filters. Is that true?**

That's correct. The RocketReach plugin for Claude Code and Cowork includes a component named prospect, which lets you describe your ideal customer in plain English. It returns a ranked table of decision-makers, and that table comes with verified contact data. This differs from the plugin's build-list component, where you filter on fields such as title, seniority, department, industry, company size and location and receive a structured table that you can export.